You send a message while a long tool call is still running in Claude Managed Agents, and the agent's wait ends. Output from a script (the short code the agent writes to call tools) has the same effect, and so does a script coming to an end. The agent may then reply, launch additional scripts, or resume waiting. These rules describe a session created with async tools, which are in beta.